**Q: Am I right that `execute_analysis_query` in the Claude Commerce Agents merchant backend doesn't care which platform serves the model?**

You are. `MerchantBackend.execute_analysis_query` runs in the deployer's own infrastructure and returns an ordinary tool result, so it works everywhere the commerce-agents repository lists: the Anthropic API, GCP Vertex AI, AWS Bedrock, Microsoft Foundry, and an in-house gateway. It applies to merchant deployments with `enable_analysis` on.

The repository's retail example uses this query method. It mounts the hosted code execution sandbox only when this variable is set:

```
MERCHANT_ANALYSIS_CODE_EXECUTION=1
```

That sandbox, unlike the query method, is served only by the Anthropic API and by Foundry deployments hosted on Anthropic.